Folder access in the Claude desktop app is granted in two steps: add a folder from the message box, then allow Claude to edit the files in it. With that permission, Claude reads what it needs from the folder and saves finished work back to it, where on the web a person might upload or drag in files. One example is adding each month's new invoices to a spreadsheet that builds a running record, and a task like that can later run on a schedule.